"Claude Console organization" is the name for an organization that builds with the Claude API. Its counterpart, the "Claude Enterprise organization," exists for using Claude apps such as claude.ai. An administrator who manages Claude for a company or team needs to know which of the two they hold, because the admin features that apply depend on the kind. Administration covers who can use the organization, what each member can do, what the organization spends, and what happens to its data.